**Q: I'm a postdoc. Can I just sign up on my own for the free Claude seats for scientists?**

Not directly. The Claude Team plan for scientists runs through principal investigators (PIs): a verified PI qualifies for a Claude Team subscription plan and then adds members of the research team to seats. Standard seats are free, and Premium seats cost $15 per month. Anthropic says 10,000 scientists around the world can get Claude at no cost to start this way. Availability is limited and final pricing is confirmed after verification at sign-up, so the route for a postdoc is to have the lab's PI, or someone in an equivalent role, apply and then be added to a seat.